**Q: I did group the Claude Enterprise usage report by model, region and context window, and a few rows still come back with nulls. I thought grouping guaranteed a value?**

It doesn't. Rows from `GET /v1/organizations/analytics/usage_report` can hold null in a grouped dimension when no value applies:

- `context_window` (the pricing tier, `0-200k` or `200k-1M`) is null on rows with no context-window tier, such as code execution.
- `inference_geo` (the inference region, `global` or `us`) is null where the region is unset. These are the rows that the filter `inference_geos[]=not_available` matches.
- `model` is null when the usage or cost isn't attributed to a specific model, such as code execution or some flat fees.

The endpoint is a legacy report for Claude Enterprise organizations and needs an API key with the `read:analytics` scope.